**Design note: security boundaries and lasting choices in a self-hosted deployment**

Several decisions in self-hosted Claude Managed Agents determine who can reach what, and some are hard to reverse.

*Credential separation.* When vault credential secrets live in a secret manager, the server reads its entire name prefix with a single identity. Isolating two groups from each other's credentials means running two deployments, each with a separate identity and a separate prefix or key vault.

*Location of stored secrets.* Splitting groups later by renaming a prefix has a cost, because a changed `prefix` hides earlier secrets from the server. The same happens after a change to `type`, `region`, `project`, `vault_url`, or the optional HashiCorp Vault settings `mount` and `namespace`, after repointing `address` to another Vault, or after removing `secret_store`. Only restoring the former values brings them back.

*Egress gateway key material on Kubernetes.* The gateway, `cma-egress`, is built from `kubernetes/egress/Dockerfile` and pushed, then given a P-384 certificate authority generated with OpenSSL 3.0 or later. The authority is stored as TLS Secret `cma-egress-ca` in namespace `cma`, while namespace `cma-server` receives the certificate in ConfigMap `cma-egress-ca` under `ca.crt`. A value from `openssl rand -hex 32` becomes Secret `cma-egress-gateway-key`, key `gateway-key`, in each of the two namespaces. The private key file `egress-ca.key` is deleted afterward, since possessing it allows impersonating any website to sandboxes. Validity runs 825 days.

*API port.* The server chart's gateway upgrade opens port 8400 to all sources. Setting `egressGateway.ownAPIPortPolicy: true` in `cma-server-values.yaml` keeps your limit in force. You must then admit clients or the load balancer, the `cma` namespace's sandboxes and dispatcher, and `cma-server` pods labeled `anthropic.com/role: environment`. Under that setting, a Prometheus scraper is allowed on 9464 through your policies rather than through `scraper.namespace`.